`1password-environments` is one of the two components of the 1Password Developer Tools plugin in the Claude marketplace, and it manages secrets in 1Password Developer Environments. Its description says when it should be used. The cases named include a user asking to import or mount a .env file, to list or create an Environment, to view or add Environment secrets, or to store an API key or token.